# Briefing: The Life of a Zoom Layers Session

A Zoom app that uses the Layers API of the Zoom Apps SDK passes through a short sequence of states, described in the Layers API reference of the Zoom plugin in anthropics/knowledge-work-plugins.

Configuration comes first. The app calls `zoomSdk.config` with `version: '0.16'` and a `capabilities` array. For context and lifecycle it lists `getRunningContext`, `runRenderingContext` and `closeRenderingContext`. Drawing takes three pairs: `drawParticipant` and `clearParticipant`, `drawImage` and `clearImage`, and `drawWebView` and `clearWebView`. The list ends with `postMessage`, `onMessage`, `sendAppInvitationToAllParticipants`, `onMyMediaChange` and `onRenderedAppOpened`.

The running context tells the app where it is displayed. In the default sidebar panel the value is `inMeeting`. Calling `runRenderingContext()` changes it automatically, to `inImmersive` for team or presentation layouts or to `inCamera` when the app runs as a virtual camera with off-screen rendering. This step can fall short: when the `aomhost` package needs downloading, `runRenderingContext` returns non-success.

```javascript
await zoomSdk.runRenderingContext({ view: 'camera' });
const { runningContext } = await zoomSdk.getRunningContext();

await zoomSdk.closeRenderingContext();
// Returns app to sidebar, runningContext becomes "inMeeting"
```

An immersive session adds a step. The meeting host, the only person who can start the immersive context, must use `sendAppInvitationToAllParticipants` to transition everyone else.

The session ends with `zoomSdk.closeRenderingContext()`, which puts the app back in the sidebar and restores `inMeeting`.